Routines are a feature of Claude Tag, which is Claude working in a Slack workspace. A routine has Claude run a task on its own schedule. The intended order is to get the task working first, by handing it to Claude in Slack and seeing the result in the thread, and then to set up a routine so that Claude runs it on schedule.